The office manager of a language school, Mei Lin, has read that she could work through student enquiries on WhatsApp from Claude. Before going further, she asks what she must have in place, since the school has no business number set up for this yet.

The tool in question is Business API Inbox for WhatsApp, a plugin in the Claude marketplace made by IniTech Software (TimelinesAI). It has one stated requirement: a WhatsApp Business API number connected to TimelinesAI. The plugin manages the TimelinesAI WhatsApp Business API inbox, and that connected number is the condition for using it.

Having no number yet does not rule the school out. A user without one can set one up in TimelinesAI. Mei Lin's order of work is to set up the number in TimelinesAI first, then use the plugin to manage the inbox from Claude.